Two colleagues approving the same app can see different first screens. One belongs to a single Claude Platform organization plus an organization with only a Claude subscription. The latter doesn't count, so no choice is presented. The other belongs to two Claude Platform organizations, of which only one can link, and may be shown both, the unlinkable one included. The screen that differs between them is **Select an organization**, part of the approval page for Linked billing, a beta on the Claude API.